`AsAny()` returns the concrete variant of a value in the Anthropic Go SDK, ready for a type assertion or type switch. It works at three levels of a Claude API response. A block of `message.Content` resolves to a type such as `anthropic.TextBlock` (field `Text`) or `anthropic.ToolUseBlock` (fields `Name` and `Input`). A stream event resolves to a type such as `anthropic.ContentBlockDeltaEvent`. That event's `Delta` resolves to a type such as `anthropic.TextDelta` (field `Text`).

```go
for _, block := range message.Content {
	if textBlock, ok := block.AsAny().(anthropic.TextBlock); ok {
		fmt.Println(textBlock.Text)
	}
}
```